**Q: I manage a sales team, and we record most calls in Gong. My understanding is that the Common Room call-prep skill favors those recordings when it researches an account. Correct?**

Yes. Within the activity history, the call-prep skill in the Common Room plugin prioritizes Gong and call recording activities, because they show what was said in earlier conversations. It also instructs Claude not to filter out call recordings by activity origin. For the account research as a whole, it follows the plugin's account-research skill and puts several things first: recent product signals, open opportunities or the renewal timeline, risk signals (declining usage, support tickets, churned seats) and key recent events (funding, executive change, new hire).